Variables and variable groups in Zoom Contact Center share the same pair of classic OAuth scopes, split between changing them and reading them. Creating, updating or deleting either a variable or a group is associated with `contact_center_variable:write:admin`, according to `classic-scopes.md` in the Zoom plugin for Claude (anthropics/knowledge-work-plugins). When an integration only gets or lists variables and variable groups, the matching scope is `contact_center_variable:read:admin`.